**Q: If a customer who already has my Zoom Marketplace app authorizes it again, I assume the OAuth callback should overwrite their stored tokens instead of adding a second row. Is that how the Zoom plugin's example works?**

Yes. In the Marketplace Publishing & ISV Guide of the partner-built Zoom plugin for Claude (`anthropics/knowledge-work-plugins`), `handleOAuthCallback(code, state)` exchanges the authorization code for tokens, looks up the account info with the access token, and then performs an upsert, an insert that becomes an update when the account already exists:

```sql
INSERT INTO zoom_installations 
(account_id, access_token, refresh_token, token_expires_at)
VALUES ($1, $2, $3, $4)
ON CONFLICT (account_id) 
DO UPDATE SET 
  access_token = $2,
  refresh_token = $3,
  token_expires_at = $4
```

An existing installation therefore gets its tokens and expiry updated. The expiry is computed as `Date.now() + tokens.expires_in * 1000` and passed in as a `Date`.